Claims adjusters at an insurance brokerage type questions into an internal agent, and since a network change last night not one message gets an answer. Short prompts, long prompts and new sessions all end in a failed turn. The brokerage runs self-hosted Claude Managed Agents, and its server sends model calls through a model gateway rather than straight to a model provider.

When every turn fails on such a server, two things get checked first: the model gateway's address and the credential that the server uses for it.

If both are correct, the developer reads the gateway's own log. A log showing that the gateway refuses part of the request means the gateway must be brought in line with the model gateway requirements. A gateway that refuses streamed calls also makes every turn fail while streaming is on.